**Some background: I've done feature engineering on ticket text for ages, and the strange tickets still get misfiled. What would change with Claude, realistically?**

Both complaints are familiar weaknesses of traditional machine learning. Such models often struggle with unstructured text and need extensive feature engineering, and they frequently misclassify outliers and ambiguous inputs or default them to a catch-all category. Claude classifies support tickets from their content and context, without relying on strict ontological structures (rigid schemes of concepts), and it is better able to interpret nuance. The realistic gain is potentially fewer misrouted or unclassified tickets needing manual intervention. Treat that as a possible reduction, since some tickets can still require a person.